A single-site `WebFetch(domain:...)` entry accepts `surfaces` in Claude Desktop on third-party (3P). With `"code"`, the block on that site applies to Code sessions only. The `disabledBuiltinTools` list must also keep one plain name, here the placeholder that matches no tool:

```json
[{ "tool": "WebFetch(domain:example.com)", "surfaces": ["code"] }, "mcp__none__none"]
```

Object entries need Claude Desktop 19.9903.0 or later. Don't put this object in a Claude apps gateway configuration, because the gateway doesn't start with it.